**Fields lost between Claude Code and the upstream**

An LLM gateway isn't the only hop that can strip what Claude Code auto mode's server-side checks depend on; an HTTPS-inspecting proxy can drop those fields as well. The way to locate the loss is to take a logged request and compare it before and after the gateway, and to have the proxy's owner repeat the exercise around the proxy when `/status` lists a **Proxy** row and the proxy inspects HTTPS. The trigger for this work is an **Auto mode server** value that switches, after Claude's reply, to `Not reaching this session` or `Disabled`.